**Keeping Claude Code's instructions in step with policy**

When an organization revises a standard, the instructions that Claude Code follows need the same revision. The procedure is to edit the skill that encodes the policy and get the policy owner's sign-off, with the edit reviewed the way a code change would be. To see whether a skill was invoked in a session, look at the session traces, where those invocations are logged.